**Giving one group extra marketplaces in Claude Code**

An administrator may want one group to have additional plugin marketplaces in Claude Code while keeping those that the whole organization gets. Replacement is the usual rule in the Enterprise Admin Console: whatever a group's policy sets in a console field normally takes the place of the organization-wide value. Marketplaces have another option, because a policy can extend the organization's list with more entries for that group. The field that allows this is **Plugin marketplaces**, on the **Plugins** page.